**Replay in the SDK thread helper**

Replay is how the SDK thread helper recovers a message thread (beta, header `message-threads-2026-08-12`) that the Claude API won't continue. The helper normally sends continue requests, which hold only new messages. If one of them returns `thread_not_found`, `thread_already_continued`, or `thread_continue_in_flight`, the helper resends the full conversation once, as a new create request. Not every thread error triggers this recovery: `thread_fingerprint_mismatch` and `thread_unsupported_request` are passed to the calling code instead.